Olu, a systems administrator at a construction company, prefers to create every Entra registration by hand in the portal so he sees each setting. He is preparing one so Claude Desktop can call Microsoft directly from employees' laptops.

The local Microsoft 365 connector in Claude Desktop on 3P supports manual registration. In **Entra admin center → App registrations → New registration**, he sets **Name** to `Claude Desktop M365 Local` or another name he likes, and sets **Supported account types** to *Accounts in this organizational directory only*. This must be a new app, not the one used for the remote connector.

Redirect URIs, public client flows, and Graph permissions come next. Finally he notes the **Application (client) ID** and **Directory (tenant) ID** from the overview page, which become the **Client ID** and **Tenant ID** values in Claude Desktop.